# How to update a bootstrap server for Claude Desktop v1.25927.0

A bootstrap server delivers configuration to Claude Desktop in third-party (3P) deployments. Version 1.25927.0 (2026-08-04) changed the response shape, the keys that a server can deliver, and user consent.

**1. Move four fields in the nested v2 response.** This was a breaking change. The new placement was:

```text
appearance
  deploymentDisplayName
  deploymentDisplaySubtitle
workspace
  endUserAttribution
  userContentRendererUrl
```

The flat MDM (device management) key names did not change.

**2. Decide which keys to move onto the server.** These became deliverable by a bootstrap server: `disableDeepLinkRegistration`, `microsoftAuthBroker`, `userContentRendererUrl`, `inferenceFoundryTenantId`, `inferenceFoundryClientId`, `inferenceCredentialHelper` (with its TTL, timeout, and silent-refresh keys), `inferenceBedrockProfile`, `inferenceBedrockAwsDir`, `inferenceBedrockAwsCliPath`, and `inferenceVertexCredentialsFile`.

**3. Decide which keys to move off it.** `claudeAiImport`, `deploymentDisplayName`, and `deploymentDisplaySubtitle` began accepting values from MDM and a local configuration file, in addition to a bootstrap server.

**4. Prepare for the consent prompt.** From this release, each user was asked once for consent when the bootstrap configuration included settings that run local commands, such as credential helpers and local connectors. The keys from step 2 that name a local executable go through that prompt.

**5. Pre-accept if appropriate.** Setting `trustBootstrapLocalExec` to `true` accepts those settings for everyone in advance. It defaults to `false` and is accepted only from MDM or a local configuration file, so the bootstrap server cannot supply it. In v1.26832.0 (2026-08-06) the key was renamed `trustBootstrapDelivery`, and the earlier name continued to work in existing profiles.